**Q: Which cells can Owkin's Pathology Explorer pick out when I use it from Claude, and do I get raw numbers or only densities?**

You get both. Through the Owkin connector in Claude, Pathology Explorer reports on six cell types: lymphocytes, neutrophils, plasmocytes, fibroblasts, eosinophils and cancer cells. Each type has two slide-level features in this group, where `{cell_type}` stands for one of the six:

- `count_{cell_type}` is the total number of cells of that type that the model detected in the slide.
- `global_density_{cell_type}` is that type's density per unit area of tissue.

Use the count when you want an absolute number for an H&E slide, and the global density when you want it relative to tissue area.